**Q: USB stick as a workspace folder in Claude Desktop on 3P, Windows. Works?**

Partly. Claude Desktop on third-party (3P) on Windows lets you attach a folder on a removable drive, such as a USB stick or an SD card, and the agent's file tools work in it. Shell commands are another matter: the sandbox, which is the VM where the agent runs code, does not mount removable drives, so those commands cannot reach the stick.

If you want the agent to run a script or a build against those files, copy the relevant ones to a local folder first and have it run against that copy.